**Q: Rotated the GitHub token on my `anthropic_beta_deployment`, and Terraform doesn't notice. Why, and how do I push it?**

Terraform never stores `authorization_token_wo`, because it is a write-only argument, so it has no way to tell that the value changed. The Anthropic Terraform provider handles this with a companion number, `resources.github_repository.authorization_token_wo_version`. Set it to any number, then change it whenever the token changes. A change sends the configured token to the API in place. The version number itself is not sent to the API.

```terraform
github_repository = {
  url                            = var.repository_url
  authorization_token_wo         = var.github_token
  authorization_token_wo_version = 2 # was 1 before the rotation
}
```